A support writer at a fitness-logging company is drafting a help article and needs the exact screens a brand-new user passes through when they register from inside Claude.

The company's connector offers Claude as a sign-in option, a beta feature for remote connectors with a Verified directory listing. A new user who selects "Continue with Claude" in the "How do you want to sign in?" dialog box sees three pages in this order:

1. Claude's approval page, which shows the name of the company's OAuth app and the details that the app asks for.
2. The company's sign-up steps, including its privacy policy and terms.
3. The company's permission screen, where the person allows Claude to access their account with the company.

After the third page, the person returns to Claude with the connector connected.